# Worked example: two setup tasks in one Rust admin program

An administrator wants a Rust program to attach a workspace to a telemetry destination and to create a Claude Tag Slack channel entry. Both tasks use beta organization resources of the Anthropic Rust SDK, and they are shaped differently.

```rust
// add_params: WorkspaceAddParams, channel_params: SlackChannelCreateParams
let attached = client.beta().organization().telemetry_destinations()
    .workspaces().add(add_params).await;
let channel = client.beta().organization().claude_tag()
    .slack_channels().create(channel_params).await;
```

The first call sends `POST /v1/organizations/telemetry_destinations/{destination_id}/workspaces/{workspace_id}` and returns `BetaTelemetryDestinationWorkspace`. Both IDs appear in the path. The second sends `POST /v1/organizations/claude_tag/slack_channels`, with no ID in the path, and returns `BetaClaudeTagSlackChannel`.

To confirm the results, the program lists each collection. `workspaces().list(WorkspaceListParams)` calls `GET /v1/organizations/telemetry_destinations/{destination_id}/workspaces` for a `Page<BetaTelemetryDestinationWorkspace>`. `slack_channels().list(SlackChannelListParams)` calls `GET /v1/organizations/claude_tag/slack_channels` for a `Page<BetaClaudeTagSlackChannel>`.

Later edits are possible on the channel only. `retrieve(SlackChannelRetrieveParams)` (`GET`) and `update(SlackChannelUpdateParams)` (`POST`) work on `/v1/organizations/claude_tag/slack_channels/{id}` and return `BetaClaudeTagSlackChannel`. The `workspaces()` resource has just three methods: `list`, `add` and `remove`.

Undoing the setup takes two `DELETE` requests. `remove(WorkspaceRemoveParams)` targets the same path as `add` and returns `BetaDeletedTelemetryDestinationWorkspace`. `delete(SlackChannelDeleteParams)` targets `/v1/organizations/claude_tag/slack_channels/{id}` and returns `BetaClaudeTagDeletedSlackChannel`.